A platform engineer at a game studio is cleaning up configuration after removing his organization from Claude Code's managed settings. He is tempted to delete every line he once added for the Enterprise Admin Console, including `parentSettingsBehavior`.

One check comes first. On any computer, SSH host, or WSL distribution where another managed setting remains and Claude Desktop runs sessions on the organization's provider, `parentSettingsBehavior` should be left as it is. Without the value `"merge"`, Claude Code by default ignores the policy that Claude Desktop passes to its sessions, and that policy includes the sandbox for Code sessions.

So an SSH build host that keeps other managed settings and runs Claude Desktop sessions on the studio's provider keeps the setting. On machines that don't meet those conditions, he removes `parentSettingsBehavior` if he set it for the console.